**Decision guide: building an agent that operates a computer, or reading what Claude did in Chrome**

Both requests tend to arrive as "Claude using a screen," but they lead to different parts of Claude Platform.

**Are you building the agent yourself?** Use computer use. On Claude Opus 5.5 (`claude-opus-5-5`), the tool version depended on the platform at the September 22, 2026 launch:

- *Claude API:* `computer_toolset_20260801` was required, and `computer_20251124` returned a 400 error.
- *Claude Models on Google Cloud (Google managed):* the same rule applied.
- *Amazon Bedrock:* the earlier `computer_20251124` tool kept working.

An agent that runs on Amazon Bedrock with the earlier tool therefore needs the newer toolset before it can move to the Claude API on Claude Opus 5.5.

**Do you also want to try fast mode?** It became available for Claude Opus 5.5 on September 22, 2026, on the Claude API, with research preview status. Choosing the Claude API for that reason settles the tool question, because computer use there requires `computer_toolset_20260801`.

**Do you want transcripts of Claude in Chrome sessions?** That is retrieval, and no computer use tool is involved. On September 18, 2026, the Compliance API local session endpoints started returning these transcripts. Check four conditions:

1. The organization is on Claude Enterprise.
2. A beta feature is acceptable for the job.
3. The request uses a Compliance Access Key (an existing one works) with the `read:compliance_user_data` scope.
4. The code recognizes the `product_surface` value `claude_in_chrome`.